The storage test for a greenhouse-climate dashboard shows a column of failures, led by "Anthropic could not assume the verify role". The developer is ready to rewrite the setup files.

That is **Test setup** for Amazon S3 customer-owned storage in Enterprise Frontier Safeguards (EFS), which is in beta. Her roles don't have fixed names such as `anthropic-efs-ingest`, so she works through three checks. She confirms that the AWS setup completed with the Claude Console dialog's file or values, in the account and region she entered. Next she confirms that she ran the dialog's command exactly as shown. Had she changed the bucket name, she would tell her Anthropic account team.

Both are clean, so she looks for an AWS organization policy that blocks Anthropic. A single such policy can cause every failed check, and in that case the setup files need no change.